A `plugin_installation_setting` object in the Claude Enterprise Plugins API holds one target's installation setting for an organization-owned plugin. It has no `id`; the pair `(plugin_id, target)` addresses it. It also records no actor, which appears on the `plugin_installation_preference_updated` activity event instead. Setting it is recorded on the Activity Feed and leaves the plugin's `updated_at` unchanged.

```json
{
  "type": "plugin_installation_setting",
  "plugin_id": "plugin_01Hq3vX8kZcN2mB7pR4tY9wL",
  "target": { "type": "rbac_group", "rbac_group_id": "rbac_group_01F3xQqQzXyWvUtSrQpOnMlK" },
  "installation_preference": "available",
  "created_at": "2026-09-02T10:00:00Z",
  "updated_at": "2026-09-02T10:00:00Z"
}
```